`hover` is one of the actions in the browser toolset defined by the Claude API's beta Messages reference. It moves the cursor onto a target and performs no click. That target can be a coordinate, meaning a point in the browser viewport, or an element on the page. The input of the action has the type `BetaBrowserHoverInput`.